# Reference card: size and length ceilings in the Plugins API

Marketplace validation and plugin upload have separate ceilings in the Plugins API, which serves Claude Enterprise organizations only.

| Where | Item | Ceiling | When exceeded |
| --- | --- | --- | --- |
| `validate_repository` | `repository_url` | 2,048 characters | `400` |
| `validate_repository` | `ref` | 255 characters | `400` |
| `validate_archive` | `archive` part or declared body length | 32 MB | `413` |
| Upload | Request body | 200 MB | `413`, `request_too_large` |
| Upload | All files uncompressed | 200 MB | `400` |
| Upload | File count | 5,000 | `400` |
| Upload | Path depth | 12 levels | `400` |
| Upload | Path length | 472 characters | `400` |
| Upload | File name | 255 characters | `400` |
| Marketplace | Plugins held | 1,000 | `400` on upload |

**Counting.** Depth includes the file name and any top-level folder wrapping the archive; path length includes that folder too. The 1,000 total covers plugins that the API does not list. Anthropic can raise the file and plugin limits.

**Short values can still draw a `400`.** `repository_url` is required, must carry no credentials, and must match `https://github.com/{owner}/{repo}`, optionally with `.git`. Other hosts, paths like `/tree/main`, and ports besides 443 or 80 are refused, as are extra fields and non-object bodies. `ref` cannot be empty, contain `..`, or use characters beyond ASCII letters, digits, `.`, `_`, `-`, `+`, and `/`. A valid-looking branch that does not exist yields `valid: false` instead. `validate_archive` needs `multipart/form-data` with a single named file part, `archive`, and nothing else; after a `413`, trim it or validate by URL.